A backend developer is building an internal dashboard for a publishing house, with a button that puts an automated agent on hold. After the click, the dashboard has to refresh the row for that job, and he planned a second request to fetch the job's details.

He can use the response he already gets. The Claude API's Pause Deployment endpoint, `POST /v1/deployments/{deployment_id}/pause` in the Managed Agents beta, answers with a 200 response whose body is a `BetaManagedAgentsDeployment` object. That object is the deployment itself, the configured instance of an agent that binds it to an environment, credentials, initial events and an optional schedule. His handler parses the JSON body and reads fields such as `id`, `name`, `status` and `updated_at` to redraw the row.